On Google Cloud (Anthropic managed), List Session Resources is reached through the host `claude.googleapis.com`. This beta endpoint lists a Managed Agents session's resources. The URL path contains the project, the location `global` and the workspace ID, then `/invoke`, and then the usual endpoint path `/v1/sessions/$SESSION_ID/resources`:

```
https://claude.googleapis.com/v1/projects/$ANTHROPIC_GOOGLE_CLOUD_PROJECT/locations/global/workspaces/$ANTHROPIC_GOOGLE_CLOUD_WORKSPACE_ID/invoke/v1/sessions/$SESSION_ID/resources
```